Reviewers at a moving company will not approve prompt changes to the Claude-powered quote estimator without a written explanation, and the developer is unsure where that text should live now that tuning is done.

A finished eval hill-climb, the Claude Platform loop of measuring an app on a fixed eval and revising it round by round, includes a short text report among its closing deliverables. Since this team wants a pull request, the report goes in the PR description. A team that wants no PR gets it as a markdown file. The report opens with the headline: test score at baseline, test score at the winning round, a confidence interval for each, and the delta. It is a companion to `report.html` and does not replace it, so the developer still regenerates that file and points readers to it.